Training has finished, and a product manager at a publishing company expects the team's customized Claude model to start answering requests that afternoon. One step is missing from her plan. A Claude model finetuned on Amazon Bedrock has to be hosted using Provisioned Throughput in Amazon Bedrock before it can be used, as the Claude Cookbook's August 2024 tutorial on finetuning Claude 3 Haiku explains.

The order is to complete the finetuning job, host the resulting model with Provisioned Throughput, and then invoke it through the Bedrock API once it is ready. Her developers need the Provisioned Throughput ARN for that last step, because the tutorial's Python code passes it as the `modelId`:

```python
provisioned_throughput_arn = "YOUR_PROVISIONED_THROUGHPUT_ARN"
response = bedrock_runtime.invoke_model(modelId=provisioned_throughput_arn, body=body)
```

Here `bedrock_runtime` is `boto3.client(service_name="bedrock-runtime")`, and `body` is the request as a JSON string.